The routine for a Claude API refusal, a response declined by a safety classifier, has two steps. Step one happens before any content is read: check `stop_reason`, and if it is `refusal`, throw away partial output and display either the explanation from `stop_details` or the app's own message. Step two is picking a way to retry on another model, because the model that declined usually declines that request again.